A home-appliance troubleshooting chat doesn't learn the washer's brand until several messages in, and each manufacturer runs its own remote parts server. Today the app ends the chat and opens a new one with the right server attached.

The Claude Messages API can take on a server later. Its MCP connector (beta) calls tools on remote Model Context Protocol servers, and adding one partway through a conversation needs a second beta header, `inline-tools-2026-09-15`. Send it together with a connector header that supports pinned tool lists, which means `mcp-client-2026-09-15` or `mcp-client-2026-11-21`. As an HTTP header, the names are separated by a comma:

```
anthropic-beta: mcp-client-2026-11-21,inline-tools-2026-09-15
```

Only one `mcp-client` name belongs in that line, and it must be one that the platform accepts. If the app is still on `mcp-client-2025-11-20`, which has no pinned tool lists, it changes connector version first.